`source` and `content` are the two ways to supply a file in a `file` block of the `anthropic_skill` resource in the Anthropic Terraform provider (in beta), and each block sets exactly one. With `source`, the path of a file on disk, Terraform state stores only the file's hash. With `content`, text written in the configuration, state stores the text itself.

```hcl
file {
  path   = "my-skill/SKILL.md"
  source = "my-skill/SKILL.md"
}
```

This block leaves just a hash of the file in state.